**Onboarding memo: OpenTelemetry options in the Anthropic Go SDK**

Welcome to the team. Our Go services call Claude through `github.com/anthropics/anthropic-sdk-go/v2`, which can emit an OpenTelemetry span for each request. With no options given, you get these defaults: spans are on, propagation (sending trace context and baggage headers with requests) is on, the content mode is `metadata_only`, each span holds at most 0.75 MB of content, no conversation ID is attached, and spans go to the tracer provider that the application registered.

Each default has its own Go option:

| To change | Use |
| --- | --- |
| Whether prompts and responses are recorded | `option.WithOpenTelemetryTracesContentMode()` |
| The content limit per span | `option.WithOpenTelemetryTracesMaxContentBytes()` |
| The conversation ID | `option.WithOpenTelemetryConversationID()` |
| Which tracer provider gets the spans | `option.WithTracerProvider()` |
| Trace context and baggage headers | `option.WithOpenTelemetryPropagation()` |
| Spans altogether, for one client | `option.WithoutOpenTelemetry()` |

The last two rows solve different problems. Reach for `option.WithoutOpenTelemetry()` when some other library already traces the Anthropic SDK. If our HTTP client instrumentation already sends the trace context and baggage headers, turn propagation off instead. The headers stop, and the SDK goes on emitting spans.

For multi-turn features, give the related calls one conversation ID so that traces link them. The value lands in `gen_ai.conversation.id` and is exported in both content modes, including `metadata_only`. Keep secrets and personal data out of it.

Remember also that OpenTelemetry options passed to the client in Go code override the `ANTHROPIC_OPEN_TELEMETRY*` environment variables as a whole, and whatever you leave out uses its default.